**Glossary: rollback terms for self-hosted Claude Managed Agents**

**Old release and new release.** The old release is what the deployment ran before an upgrade, and the new release is what the upgrade installed. A rollback goes from new to old.

**Migration.** An upgrade migrates the deployment's database, and the operator can't reverse that step. For this reason the rollback method rests on one test: whether the old release is able to run on the migrated database.

**Accept and refuse.** An old release accepts the migrated database when it can run on it, and refuses it otherwise. A refusal leaves the database unchanged.

**Redeploy.** This method puts the old release back on the migrated database. It applies when the old release accepts the database, and every record survives. An operator who doesn't know whether the database will be accepted should try a redeploy, since a refusal alters nothing and a restore is still open. One caution applies to 0.16.x or earlier: after a redeploy to those releases, sessions that the new release served can fail or end and can lose their `/workspace` files.

**Restore.** This method brings back the database backup. It is the choice when the old release refuses the migrated database, and everything written since the backup started is lost.

**First dynamic workflow run.** This event closes the redeploy route to releases 0.18.0 and earlier. After any agent has started a dynamic workflow run, those releases refuse the database, and a failed run counts just as a successful one does. A restore is then the way back to them. An operator who wants to keep the redeploy route open can set `workflows.enabled` to `false` before any first run takes place.